**Our CI catches a "name taken" error, grabs the returned plugin ID, and pushes a new version to it. Any reason not to automate that?**

Yes: the plugin might not be yours. In the Claude Enterprise Plugins API, `plugin_name_taken` (409) means the marketplace already holds that name, and `details.plugin_id` points to the holder, which someone else could have made.

Add a check first. Fetch the plugin and read `created_by`, which is `null` when no creator is recorded:

```
GET /v1/organizations/plugins/plugin_01Hq3vX8kZcN2mB7pR4tY9wL
```

Upload versions to it only when it's the plugin that you meant to update. If it is a different plugin, or the error has no `plugin_id`, upload under another name.